**`/remote-env`**

`/remote-env` is a Claude Code terminal command that opens a picker of your existing cloud environments. The one you choose becomes the default for cloud sessions you create from the CLI, such as with `claude --cloud`.

```text
/remote-env
```

Setting the default is all it does. It doesn't start a session, and it can't add or edit environments; those tasks belong to the environment selector.